To have the Claude API condense a long conversation by itself, a Python application makes three choices on the request: it calls the beta messages endpoint, lists `"compact-2026-01-12"` in `betas`, and adds a `context_management` edit whose type is `"compact_20260112"`. Together they enable the beta compaction feature. The flag is written with hyphens and the edit type with an underscore.

```python
import anthropic

client = anthropic.Anthropic()
messages = [{"role": "user", "content": "Help me build a Python web scraper"}]

response = client.beta.messages.create(
    model="claude-opus-5-6",
    max_tokens=16000,
    betas=["compact-2026-01-12"],
    context_management={"edits": [{"type": "compact_20260112"}]},
    messages=messages,
)
```